Message Batches API rate limits on the Claude API depend on the organization's usage tier and are shared across all models. The Start tier allows 1,000 requests per minute (RPM) and 200,000 batch requests in the processing queue. Build raises those figures to 2,000 RPM and 300,000, and Scale raises them to 4,000 RPM and 500,000. One value stays the same on all three tiers: a batch can hold at most 100,000 batch requests, each being one part of a Message Batch.